**Q: Our QA team keeps its tests in Cucumber Studio. If we hook up the Cucumber Studio MCP server, an AI assistant can fetch our scenarios and test runs from there, right?**

Yes. The Cucumber Studio MCP server, a Model Context Protocol (MCP) server in the Claude plugin marketplace, lets AI assistants retrieve four kinds of data from Cucumber Studio: test scenarios, action words, test runs and project information. Scenarios and test runs are both covered, so an assistant can pull them with tools such as `cucumberstudio_list_scenarios` and `cucumberstudio_list_test_runs`. Action words come through tools like `cucumberstudio_list_action_words`, and project information comes through `cucumberstudio_list_projects` and `cucumberstudio_get_project`.